**Q: I need to test a stdio MCP server I don't trust, and my MCP Inspector has real OAuth tokens saved. How do I fence it off? Same question for remote servers.**

The rule for the MCP Inspector (v2) is to connect only stdio servers you would trust with your stored secrets, because they run as your user and can read files such as `secrets.json`. To isolate one you don't trust, wrap its command in a container and use that as the stdio command, for example:

```
docker run -i --rm --network none <image>
```

Replace `<image>` with the image that holds the server.

Remote servers are a different case. HTTP and SSE servers run no local code, so they need no process isolation.